**Q: When the Small Business plugin reads my company's website during onboarding, what basic facts is it after, and where do they end up?**

Three of the fields that the smb-onboard skill's website research extracts describe the business itself. The first is what the company actually sells, which goes into the business context and gives a sharper picture than a one-line description from the owner alone. The second is who it sells to: consumers, businesses, both, or a specific niche. That feeds every skill in Anthropic's Small Business plugin that drafts customer-facing copy. The third is the service area or locations, which the plugin's local-service and retail skills use.